Counting the input tokens and steps of only the top-level agent loop in the TypeScript Claude Agent SDK takes two filters. One keeps assistant messages that have no `parent_tool_use_id`, which leaves subagent messages out. The other adds `message.message.usage.input_tokens` only when `message.message.id` hasn't appeared before, because parallel tool use repeats an ID with identical usage. A set named `seenIds` handles the second filter, and its size doubles as the step count.

```typescript
const seenIds = new Set<string>();
let totalInputTokens = 0;

// inside: for await (const message of query({ prompt }))
if (message.type === "assistant" && !message.parent_tool_use_id) {
  if (!seenIds.has(message.message.id)) {
    seenIds.add(message.message.id);
    totalInputTokens += message.message.usage.input_tokens;
  }
}

// after the loop
console.log(`Steps: ${seenIds.size}`);
console.log(`Input tokens: ${totalInputTokens}`);
```